The head of engineering at a logistics firm is drafting next year's plan. Her team uses one AI coding assistant per developer, and the larger jobs keep stalling because a single assistant works through them one step at a time. She wants to know whether that setup will still make sense.

Anthropic's 2026 Agentic Coding Trends Report addresses this in Trend 2, "Single agents evolve into coordinated teams." It predicts that in 2026 organizations will be able to harness several agents acting together on task complexity that was difficult to imagine a year earlier. Its forecast is that multi-agent systems will replace single-agent workflows. The mechanism it names is parallel reasoning across separate context windows, meaning the working memory each agent holds, and it says organizations will adopt such workflows to maximize performance gains.